# A TypeScript retry loop for pushed authorization requests

Back-end calls to Claude Platform OAuth (beta) usually fail with a JSON body containing `error` and `error_description`. The same two fields reach your redirect URI as query parameters, alongside `state` and `iss`, when the failure happens in the browser step. The PAR (pushed authorization request) and token endpoints can also answer in another format, possibly not JSON: under rate limiting, during an outage, for an unknown `grant_type`, or for a parameter that's too long.

```typescript
async function pushRequest(buildBody: () => Promise<URLSearchParams>) {
  for (let attempt = 0; attempt < 5; attempt++) {
    const res = await fetch("https://auth.claude.com/v1/oauth/par", {
      method: "POST",
      headers: { "Content-Type": "application/x-www-form-urlencoded" },
      body: await buildBody(),
    });
    const json = await res.json().catch(() => null);
    if (res.ok) return json;
    if (typeof json?.error === "string") throw new Error(json.error);
    if (res.status === 501) throw new Error("endpoint turned off");
    if (res.status !== 429 && res.status < 500) throw new Error("bad request");
    const asked = retryAfterMs(res.headers.get("retry-after"));
    await new Promise((r) => setTimeout(r, Math.max(asked, 1000 * 2 ** attempt)));
  }
  throw new Error("out of attempts");
}
```

`retryAfterMs` is your own helper that converts the header to milliseconds, or returns 0 when it's absent. The attempt count and base delay are this example's choices.

The order of the checks matters, because the first rule that fits wins. `501` means Anthropic has turned the endpoint off, so it's tested before the general `429` and `5xx` case and never retried. Any remaining status is a fault in the request. The loop lives in application code because an HTTP client's automatic retries might not run for these responses, and `Math.max` keeps the wait at least as long as `retry-after` asks.

One rule outranks all of these if you adapt the loop for the token endpoint: a refresh that fails without a string `error` goes to refresh-failure handling, whatever its status.